**Do custom tool results always follow their calls in a Claude Managed Agents stream?**

*I've built plenty of event consumers, and my C# loop assumes call first, result second. Safe?*

No. In the beta Managed Agents stream, the server's `BetaManagedAgentsUserCustomToolResultEvent` can show up ahead of the `BetaManagedAgentsAgentCustomToolUseEvent` it belongs to. A call that already has a result shouldn't run. Whenever a result arrives, add its `CustomToolUseID` to a set of closed calls and remove it from the calls you approved but haven't yet run. Then ignore any custom tool call whose ID is in that set.

```csharp
Dictionary<string, BetaManagedAgentsAgentCustomToolUseEvent> approved = [];
HashSet<string> closed = [];

// For each stream event e:
switch (e.Value)
{
    case BetaManagedAgentsAgentCustomToolUseEvent call when !closed.Contains(call.ID):
        // Check the permission and handle the call.
        break;
    case BetaManagedAgentsUserCustomToolResultEvent result:
        approved.Remove(result.CustomToolUseID);
        closed.Add(result.CustomToolUseID);
        break;
}
```